**`run_one`: failure isolation for subagents**

`run_one` is the wrapper around every subagent launched by `run_workflow`, the function behind the custom Workflow fan-out tool in the Claude API orchestration-mode example (Anthropic Python SDK, `claude-opus-5-6`). It catches any exception and returns a descriptive string, so the other subagents carry on. Separately, if no usable subtasks arrive, `run_workflow` returns an error message and `True`; the main loop sends that back as a `tool_result` with `is_error` true.

```python
if not subtasks:
    return "Workflow error: no usable subtasks were provided.", True

def run_one(prompt: str) -> str:
    try:
        return journaled(prompt, lambda: run_subagent(model, prompt))
    except Exception as error:
        return f"(subagent failed: {type(error).__name__}: {error})"
```